`exam-forecast`, a skill in the law-student plugin of Anthropic's claude-for-legal repository, lists several limits on what it does. It does not predict specific questions, because past exams "show patterns; they don't show you tomorrow's prompt." Without prior exams from the professor it cannot forecast at all and falls back to "here's what the syllabus covers, study that." With only 1-2 past exams it does not work reliably, and it flags that case as a thin sample.